Being unable to create an Admin API key is expected on an individual Claude Console account. The first step for such an account is setting up an organization at `platform.claude.com/settings/organization`, the Console's Organization settings page. Where the company already has a Claude Console organization, that organization can be used for these calls. A claude.ai Team plan organization is excluded. These eligibility rules belong to the Admin API, so they also govern the Claude Code Analytics API within it.